Broader coverage of common use cases separates the Claude API's two beta features for summarizing older turns on the server. The one that the API triggers at a set input token count, compaction at a token threshold, covers fewer of them. The one that the developer triggers with a request covers more, and Anthropic advises using it anywhere it is available. Its name is compaction on demand.